**Turning preview fragments into a message-shaped object in Python**

A Python client rendering a Claude Managed Agents (beta) reply mid-generation wants a running snapshot that looks like an `agent.message`. That takes two pieces. One is a dictionary the application owns, mapping event IDs to snapshots. The other is a function that accepts the current snapshot plus the new preview event and returns the updated snapshot, until the final buffered `agent.message` takes its place. The SDK supplies the second piece as `accumulate_managed_agents_event`.

```python
previews: dict[str, BetaManagedAgentsAgentMessageEvent] = {}

# for an event_delta
preview = accumulate_managed_agents_event(previews.get(event.event_id), event)
```